A compliance director has a policy amendment due in 25 days and a decision on filing a comment also due in 25 days. A nudge is proposed for the first and none for the second, and he asks why.

The windows differ in the gap-surfacer skill of the regulatory-legal plugin in Anthropic's claude-for-legal repository. Its due-date reminder logic runs during the status report and the scheduled agent, and covers gaps with status "open" or "in-progress". Under that logic, types `partial`, `full`, `new-policy` and `none` qualify when due within 30 days, with the subject "⏰ Reminder: compliance gap due in [N] days". A `comment-decision` item qualifies within 21 days of the comment deadline, which is tighter because the drafting window is shorter. Its subject is "💬 Comment-decision deadline in [N] days".

In both cases Claude previews the Slack DM only if no reminder went out in the last 7 days, and sends only after the user confirms.